**Q: Tired of managing secrets. Which Claude API auth options don't involve a key at all?**

Three of the four methods for Claude Console organizations are keyless: CLI sign-in with the `ant` CLI, Workload Identity Federation, and App Attest. Each gives your code a short-lived access token for one workspace in your organization, so you have no key to create, copy, or rotate.

The option open to you depends on where the code runs. CLI sign-in is for your own computer, Workload Identity Federation is for CI or a server or cluster with an identity provider, and App Attest is for an iOS or macOS app. A server with no identity provider, or a tool that asks for a key, still calls for a Developer API key.